**Q: How do I get my last Remote Control session back in Claude Code? And can Claude tell which of my sessions are disconnected?**

Use the `--continue` flag:

```
claude remote-control --continue
```

It resumes the most recent Remote Control session. Claude Code 2.1.229 (August 12, 2026) documented this command.

For the second part, the same release improved `ListAgents`, the tool that lists your sessions. It began marking disconnected Remote Control sessions as `offline` and labeling your cloud sessions as `cloud`, so both kinds can be recognized in the list.